Paytm Payment Gateway on the Claude marketplace gives Claude 12 tools, and every tool name begins with the prefix `fetch_`. In the order the listing presents them, they are:

```
fetch_all_orders
fetch_payment_options
fetch_card_bin_details
fetch_order_status
fetch_payment_links
fetch_transactions_by_link_id
fetch_refund_status
fetch_refunds
fetch_subscription_status
fetch_order_by_transaction_id
fetch_settlement_orders
fetch_settlements_by_date
```

These tools are listed for use with a connected Paytm merchant account.